Reasoning can go missing in a multi-model Claude conversation even when the harness never touched the history. If a turn goes to a model that is unable to read another model's thinking blocks, that turn runs without them. Routing produced this loss, so it belongs in its own count, reasoning lost by routing, with the conversations and turns affected, beside the tally of prefix breaks (failures caused by edits to earlier content). The Claude API marks such turns with `model_binding_mismatch` entries.